**Self-hosted sandbox for Claude Managed Agents: must I write the process that picks up sessions myself?**

Prebuilt self-hosted workers already do that job. A self-hosted sandbox runs an agent's tool calls on your own infrastructure while Claude runs on Anthropic's side, and a worker is the piece that carries those calls out. The prebuilt workers claim sessions from your self-hosted environment and then run the tool calls of those sessions.

You can get them in four places: the `ant` CLI, the Python SDK, the TypeScript SDK and the Go SDK. A team whose backend is written in Go, for instance, can use the worker in the Go SDK.